The Shortcut plugin's Claude marketplace listing includes twelve retrieval tools, each starting with `get_`:

```
get_current_iterations
get_doc
get_epic
get_file
get_iteration
get_member
get_objective
get_project
get_story
get_story_history
get_team
get_upcoming_iterations
```

Iterations account for three of the twelve and stories for two. The remaining seven are named for docs, epics, files, members, objectives, projects and teams.